**Q: Which algorithm should I look at for the keyword half of my retrieval pipeline?**

Look at BM25, short for Best Match 25. It is a popular algorithm for lexical search, meaning search by exact keyword match, in RAG (retrieval-augmented generation) pipelines, and it is the one used in the Claude Academy course "Claude with Amazon Bedrock". BM25 is used alongside semantic search when precise keyword matching is needed, for instance when a user asks about a specific incident ID like "INC-2023-Q4-011" that an embeddings-based search might miss. In the course's hybrid design, both searches run in parallel and their results are merged.